The last thing to undo after fixing a Claude Enterprise MCP tunnel's domain or ID is a pair of temporary changes. A team deploying through Argo CD switched off automatic deployment of edits before touching `tunnel.domain` or `tunnel.id`, and set one value to `false` after noting what it had been. Once the earlier cleanup steps are done, both go back: automated sync is turned on again and `setup.skip` regains its recorded value.